A developer adapting an advisor workflow for her firm sees that last quarter's saved copy of a household already has its accounts laid out. Copying it and updating the numbers looks quicker than starting over, and she asks why the workflow doesn't do that.

The `/pre-meeting` skill of Anthropic's Claude for Financial Advisors plugin builds each new saved portfolio fresh in the portfolio analytics platform instead of cloning a previous prep. A clone would carry the account structure forward, but the next step re-keys today's holdings and re-resolves every position anyway. Counted in calls, cloning costs a clone, a rename and an update, while a create costs one. The clone tools also generate their own names, so applying the skill's dated name, `"{Household Name} — Pre-Meeting {YYYY-MM-DD}"`, would take a second write regardless.